An amateur-astronomy planner tested one handoff, from Claude Opus 5.5 to Claude Fable 5.1, and the second model carried on from the first one's reasoning about a night's observing order. The developer ticked the reverse direction as working without running it.

That assumption fails. Under preserved thinking, the Claude Platform feature that decides which returned thinking blocks are usable, a model reads only some other models' blocks, and the relationship can run one way. Claude Fable 5.1 reads blocks from Claude Opus 5.5, whereas Claude Opus 5.5 can't read blocks from Claude Fable 5.1.

Capability is no guide either, since moving to a more capable model can still drop the reasoning. Before any switch, look up the exact from-and-to pair in the preserved thinking table of model switches. An incompatible pair raises no error: the API drops the blocks and Claude answers without them.